Sofia teaches a coding bootcamp whose students plan features, build Vue interfaces and commit to Git all day. She wants to know where reusable Claude Code expertise lives and whether she must write all of it herself.

According to the `claude-automation-recommender` skill (claude-code-setup plugin, Anthropic's anthropics/claude-plugins-official repository), skills are packaged expertise, workflows and repeatable tasks, created at this path:

```
.claude/skills/<name>/SKILL.md
```

Some skills are also available through plugins, which are installable collections of skills. For Git commits there is `commit` from commit-commands. React, Vue or Angular work points to `frontend-design` from the frontend-design plugin, and feature planning points to `feature-dev` from the feature-dev plugin. Building plugins points to `skill-development` from plugin-dev, while automation rules point to `writing-rules` from hookify. Sofia's students match the first three, so those skills can come from plugins.